**The member list as access list**

The member list of a private channel functions as an access list for tools connected there in Claude Tag. Claude uses such a tool through its own account, and whatever that account can read is available to every channel member through Claude. The tools are for members only and carry the access they were given. Since each person in the channel can reach the same data by asking Claude, the member list should be kept tight.